A paralegal inherits a file from a colleague who has left the firm. The margin notes point to cases by half-remembered names and garbled citations, and an old memo mentions authorities throughout its paragraphs. He has to work out which cases are meant.

Descrybe Legal Engine, listed as a plugin in the Claude marketplace, handles both halves of the job. Through its Descrybe Connector, which gives Claude access to research tools for U.S. primary law, it can find cases from citations or messy references, and it can extract authorities from pasted text. Two of the tools on its listing are `find_case_from_reference` and `extract_case_references`.

He can paste the memo's text and ask Claude to extract the authorities in it. For each margin note, he can give Claude the citation or the messy reference and ask it to find the case.